**Q: What does the response look like when I list Claude Tag Bundles, and in what order do they come back?**

The Claude Tag API (beta, Claude Enterprise organizations only) returns a paginated list with the newest Bundles at the top. A Bundle is a named set of access for Claude in Slack. The items are in `data`, alongside a `next_page` field. Every item carries `type` set to `bundle`, plus `id`, `display_name`, `description`, `instructions`, `created_at`, and `updated_at`.

```json
{
  "data": [
    {
      "type": "bundle",
      "id": "capp_011CZkZjLP1cWxj5EtMmdgbq",
      "display_name": "Support tools",
      "description": "Issue tracker and the support runbooks repository.",
      "instructions": "Check the support runbooks before you answer a customer question.",
      "created_at": "2026-09-12T08:15:30Z",
      "updated_at": "2026-09-30T13:02:47Z"
    }
  ],
  "next_page": null
}
```